**`PreModelSwitch` and `PostModelSwitch` matchers in Claude Code**

On the Claude Code hook events `PreModelSwitch` and `PostModelSwitch`, the matcher is compared with the canonical name of the model that the session switches to. It can be a single name, a set of alternatives or a regular expression:

- `claude-opus-5` names one model.
- `claude-opus-4-6|claude-opus-5` names two alternatives.
- `.*opus.*` is a pattern over the model name.